Skipping ahead is risky when a setting can't be reversed later, and a company getting ready to give its customers Enterprise Frontier Safeguards (EFS) on Claude Platform meets several such settings. For that reason the setup is worked through in its stated order. It's done once, every step takes place in whichever organization handles customer traffic, and the person doing it holds the Organization Admin role.